Choosing where model requests go is part of configuring Claude Desktop 3P, and an organization using the Enterprise Admin Console has one option closed to it. The console, which Anthropic hosts, replaces an MDM profile or a bootstrap server as the place where settings are managed. The inference provider that can't be used with it is the Claude API.